# Design note: branches in an onboarding service for Enterprise Frontier Safeguards

This note describes the branches that a platform's onboarding service needs when it offers Enterprise Frontier Safeguards (EFS) to end customers on Claude Platform.

**Branch 1: who decides eligibility.** The answer depends on what Anthropic has told the platform. If Anthropic said that customers apply to it directly, the service has no eligibility list to query and must not mark any customer as eligible. Each customer on that path has to hold their own bucket and key, and reviewing Safety Cases is each customer's own job.

**Branch 2: marking at creation.** Where the platform does mark customers, one request can create the user profile and mark it. The create request needs the `platform-efs-attestation-2026-11-05` beta together with `policy_attestations`. Java and PHP spell the field `policyAttestations`, while C# and Go spell it `PolicyAttestations`. SDK and CLI callers use the beta create method and pass the beta. Neither addition differs between EFS and zero data retention (ZDR), so one code path can build the request for both. For a marked customer, the service has no step that issues an EFS verification link, because Anthropic accepts the mark in place of its own verification.

**Branch 3: customers with downstream customers.** Intake should ask whether the customer serves Claude to customers of their own. If so, onboarding can extend EFS only to that customer's internal use, and an eligible customer who wants EFS has to tell the platform which requests are internal. EFS for the downstream customers is outside this service, and questions about it go to the Anthropic account team.